To get direct messages (DMs) on Discord through to the assistant in Claude Code, a user first obtains a pairing code by DMing the bot. A reply depends on Claude Code running with the `--channels` flag, so a silent bot is a reason to confirm that the session was started that way. Once the code is submitted in the Claude Code session, the following DM goes to the assistant. The Discord plugin's command for submitting it is `/discord:access pair <code>`.